Searches and code mapping for Zoom Virtual Agent can go wrong because the documentation and the official sample repositories use different names. The partner-built Zoom plugin for Claude flags this in its virtual-agent skill under the heading "Version Drift Notes". The documentation now says "Virtual Agent", while the samples still contain the older naming `virtual-assistant` and `liveSDK`.